A university's web team wants a model to pick the better of two course-catalog blurbs generated through the Claude API, hundreds of times over. They assume a model will be more neutral than a tired editor.

A model used this way is an LLM judge, and it has four biases to guard against:

- **Position bias:** in a pairwise comparison, the A/B order affects the verdict. Randomise the order per case, or score both orders and average.
- **Verbosity bias:** judges favour longer answers unless told not to reward length for its own sake.
- **Self-preference:** a judge tends to favour outputs resembling its own model family's. Avoid making the exact model under test its own judge.
- **Label deference:** this arises when the judge is told which response is the reference, baseline or human one. Keep that information out of its prompt.